A landscaping company owner has hours scattered across a shared sheet and a photo of the whiteboard in the shed. She wants to see every worker's week in one consistent shape before anyone gets paid.

The payroll-prep skill in Anthropic's Small Business plugin, kept in the GitHub repository anthropics/knowledge-work-plugins, includes a step called normalizing. It tells Claude to turn the incoming hours into one row per person per day, using these columns:

```
person | date | in | out | break_min | regular | ot | pto | holiday | job
```

Each row holds the worker, the date, the clock-in and clock-out times, break minutes, hours split into regular, overtime, paid time off and holiday, and the job. A worker who put in five days therefore shows up as five rows. The plugin's README says the owner should review all outputs before use.